**Where Claude puts the arguments for a tool call**

Before your application can run a function that Claude has requested through the Claude API, it needs to know which argument values Claude chose. Those values arrive as a dictionary attached to the tool use block, which is the response block carrying Claude's request. With that block stored in a Python variable named `tool_use`, the dictionary of arguments is available as `tool_use.input`.

```python
tool_use = next(b for b in response.content if b.type == "tool_use")
tool_use.input  # dictionary of arguments for your function
```